Balancing intelligence against cost is the stated aim of a model routing capability described on Claude Marketplace. Each request, the listing says, goes to the best model for the task at hand. That routing belongs to Grok Build, an AI coding platform powered by Claude and designed for teams and agents to build software together.